**New to this. My agent writes scripts and I need somewhere to run them. If I use Claude Managed Agents, do I have to build my own sandbox like I did with the Messages API?**

You don't. Provisioning a sandbox for agent-generated code is your responsibility when you write an agent loop on the Messages API. In Claude Managed Agents (beta), the session sandbox takes over three kinds of work: code execution, file operations, and bash. A session is the stateful resource in which the agent works on your task, and built-in tools run in its sandbox automatically. For an agent that writes scripts, that removes the self-provisioned sandbox from the list of things you manage after migrating.